The bookkeeper at a small food bank dreads application season, because she expects to rearrange the same numbers into a new layout for every funder. This year one funder tells her to send the materials as they are. That funder uses Grant Guardian, the Patrick J. McGovern Foundation's tool for reviewing nonprofit finances. As the foundation's Claude Enterprise case study describes it, Claude does the sorting inside Grant Guardian. It extracts key metrics from a nonprofit's financial materials regardless of format, then organizes them into a standardized profile that matches the particular funder's criteria and values. Because Claude processes the varying formats and identifies the relevant financial indicators itself, nonprofits are not required to reformat their materials. The funder, in turn, can compare applications directly.